Public datasets on boundaries, demographics, infrastructure and climate are collected in a curated library belonging to Felt, a platform for interactive maps. Claude can draw on that library during geospatial analysis. The Claude marketplace listing for Felt Maps credits this access to the Felt MCP (Model Context Protocol) server.